# Incident review: a nightly sync gave Claude write access to the wrong repository

**System:** an illustrative job that sent a saved write access list to Update Bundle Repositories in the Claude Tag API (beta, Claude Enterprise organizations only). A Bundle's repository lists determine which GitHub repositories it grants to Claude.

**Timeline**

1. The saved list held `northwind/billing`.
2. That repository became `northwind/billing-legacy`, and a new repository took the name `northwind/billing`.
3. The job failed with `400` and `repository_renamed`, and nobody investigated.
4. An administrator added `northwind/docs` to the write access list, so the Bundle stored the new name.
5. The next run succeeded. The new `northwind/billing` gained write access, while `northwind/billing-legacy` and `northwind/docs` were removed.

**Cause**

The refusal of former names has exceptions. Once something else holds the name and you are allowed to add it, the API accepts it when:

* the list changed after the rename, as in step 4;
* the request also carries the renamed repository's current name;
* two renames happened without a stored-name update between them, and you send the middle name;
* the original repository was deleted or transferred; or
* the entry is `owner/*` and a different connected GitHub organization now has that name.

Acceptance grants whatever took the name and drops any renamed repository or organization missing from the request.

**Limits did not intervene**

The stale name was an added entry, so repository limits applied, but the Bundle was well below them: 1,000 distinct entries in the list being added to, 32 GitHub organizations and personal accounts, and 5,000 individually named write-access plus 5,000 read-only repositories per organization or account. Exceeding one returns `400` with `repository_limit_exceeded`.

**Fix**

The job now reads the current list and merges before it sends.